The owner of a bike repair and rental shop learns weeks later that a customer contested a charge. She wants such problems raised at once, along with payments that never went through.

The risks scan in the business-pulse skill, from Anthropic's Small Business plugin, covers these. Any new Stripe or PayPal dispute opened in the report's window is always a watch-list item. Failed or pending payments from PayPal, Square or Stripe are flagged when they exceed 200 in the business's currency. The same scan flags DocuSign envelopes that were sent and remain unsigned for more than 3 days, and it flags missing receipts piling up when Expensify shows 5 or more expenses without receipts in the window. A failed payment of 150 would fall under the threshold, while a newly opened dispute would be listed.